**Checklists in Agent Skills**

A checklist in an Agent Skill is an explicit list of the steps in a multi-step workflow, written into the skill's instructions. It does two things for the agent: it helps the agent keep track of how far it has progressed, and it helps the agent avoid skipping steps. Checklists are especially useful when the steps have dependencies on one another, or when the workflow contains validation gates, meaning checks that sit between one step and the next.